An application that logs token consumption for each streamed Claude API call has two sources to draw from. Code that works with the events finds usage information in the event for message-level updates, which is `message_delta`. Python code that uses the SDK's `client.messages.stream()` helper can skip the events and read usage from the complete message that `stream.get_final_message()` returns.

```python
with client.messages.stream(
    model="claude-opus-5-6",
    max_tokens=64000,
    messages=[{"role": "user", "content": "Write a story"}]
) as stream:
    final_message = stream.get_final_message()
    print(f"Tokens used: {final_message.usage.output_tokens}")
```